Marcus is connecting a nonprofit's GitHub accounts so that volunteers can hand code tasks to Claude Tag. Two rows look wrong to him: one has a greyed-out button he can't click, and the other shows a status about permissions.

These are separate signals on **Organization settings > Git providers** in the Claude organization's settings. A disabled **Link** button means he can't link that GitHub account yet. The button's tooltip names the reason, such as not being an owner of that GitHub organization, so Marcus should read it before trying anything else.

A **Needs permissions** status means the Claude GitHub App installation on that account has a pending request. The **Review permissions** control takes him to github.com, where the request is approved.